Loss of good standing and franchise-tax defaults are the outcomes that a missed or incorrect state filing can cause. Add that such a filing costs fees and amounts to a formal representation from the entity, and submitting a Statement of Information, annual report or franchise tax return to a Secretary of State becomes an act with legal consequences. That is how the entity-compliance skill, in the corporate-legal plugin of `anthropics/claude-for-legal`, explains why it gates filings for non-lawyer users.